**Q: A colleague keeps saying "Claude A" and "Claude B" when talking about building Agent Skills. Are those two different models?**

They are labels for two roles that Claude instances play. Claude A is the instance you work with to design and refine the Skill's instructions. Claude B is a fresh instance with the Skill loaded, and it tests those instructions on real tasks. Several instances can fill the Claude B role.

Involving Claude this way is the most effective process for developing a Skill. It rests on two abilities of Claude models: writing effective instructions for agents, and identifying what information agents need.